**I'm estimating runtime cost by reading `stats.active_seconds`. Right field?**

No, switch to `usage.active_seconds`. A Claude Managed Agents (beta) session has two fields named `active_seconds`, and they measure different things.

`usage.active_seconds` is the cumulative time during which at least one thread in the session was running. When concurrent threads overlap, the shared stretch counts once. Runtime cost is priced on this duration.

`stats.active_seconds` adds together the active time of each individual thread, so overlap is counted for every thread involved. Suppose two threads each run for 60 seconds during the same minute. The `usage` figure grows by 60 seconds, while the `stats` figure grows by 120. In a multiagent session with parallel threads, basing an estimate on `stats` would overstate the priced time.